**Our gateway has to restructure system prompts. Should it delete Claude Code's attribution block? A colleague says `CLAUDE_CODE_ATTRIBUTION_HEADER=0` is really a privacy switch.**

Don't delete or relocate it in the gateway. The attribution block is the short entry Claude Code prepends to the system prompt, and Anthropic and the cloud providers' Claude endpoints read it for attribution. Omit it at the client: with `CLAUDE_CODE_ATTRIBUTION_HEADER=0`, the Claude Code CLI leaves it out.

Your colleague is mistaken. The variable is there for compatibility with gateways and third-party caching. On a direct connection the Anthropic API receives the full request regardless, so it isn't a privacy control. Auto mode classifier requests also keep the block when they go to `api.anthropic.com` and the active credential isn't an Anthropic profile or federation credential.